**The `code_challenge` I computed for Claude Platform OAuth ends in `=`. Is that fine?**

Strip it. Claude Platform OAuth (beta) uses PKCE, in which your app creates a `code_verifier` and sends a hash of it in the pushed authorization request (PAR). The formula is `BASE64URL(SHA256(code_verifier))` without padding, and the trailing `=` is padding. The verifier must be 43 to 128 characters long, and `code_challenge_method` is `S256`.

In Python, with the standard library:

```python
import base64, hashlib, secrets

code_verifier = secrets.token_urlsafe(64)  # 86 characters
digest = hashlib.sha256(code_verifier.encode()).digest()
code_challenge = base64.urlsafe_b64encode(digest).rstrip(b"=").decode()
```

Keep the verifier, because you send it as `code_verifier` when you exchange the authorization code at the token endpoint.